About 150 words is the target, and 200 words is a hard limit to be counted before sending, for the chat reply that accompanies a report in the Claude for Manufacturing plugin. The short reply applies only once the full page exists, either at a URL returned by a publish or as an HTML file named in the reply. If nothing could be written, the whole page goes into the reply. This is the exception for reports in `shared/replies.md`, and it covers the morning report, the Operations page and the supplier bid comparison.